Agencies and enterprises that manage several brands may have more than one Agility instance under a single account. Such teams can switch contexts between those instances without leaving the conversation they are having with an AI assistant. According to its listing in the Claude marketplace, the connector that allows this multi-instance work under one account is the Agility CMS MCP server.